A newly promoted sales director, Marcus, has an executive meeting next week and is unsure what to type to get a useful quarterly report. His first draft was simply "summarize our sales," which says nothing about dates or readers.

In Claude.ai, a sales report request starts with connecting the CRM so that Claude can pull the data. The prompt then states the timeframe, the metrics and the segments to analyze, describes the audience, and lists any specific questions the report should answer. Marcus rewrites his request:

```
I need a Q4 sales report for our exec team meeting next week.
Pull October through December from HubSpot.
Break it down by segment: Enterprise, Mid-Market, and SMB.
For each one, show revenue, number of deals, and win rate.
How much did revenue grow vs Q3, and was it from more deals or bigger deals?
```

The prompt now covers the period, metrics, segments, readers and a question.